`system` and `tools` are create-only fields on a message thread, the beta feature that keeps a Claude Messages API conversation on the server for a short time. Include them with `"thread": {"type": "create"}` and drop them from continue requests, since the thread retains the original values. Sending either one on a continue request, even as `null`, returns a 400 error. A replay after the thread is lost is a new create request, so both fields go back in.

```python
client = anthropic.Anthropic()

first = client.beta.messages.create(
    model="claude-opus-5-6",
    max_tokens=1024,
    system="You are a cooking assistant.",
    messages=[{"role": "user", "content": "What goes with risotto?"}],
    thread={"type": "create"},
    betas=["message-threads-2026-08-12"],
)
```